Which effort level should generate a multi-section onboarding handbook in one request? A developer at an HR software company is about to pick `max` for Claude Fable 5.1, assuming the highest setting suits the longest job.

For long deliverables, `high` is the simpler choice, and it is the recommended starting point on Claude Fable 5.1. At `xhigh` and especially `max`, the model can think longer before replying. It might compose much of the handbook in its thinking and then compose it again in the reply, which adds waiting time and output tokens.

Moving up should follow evidence. The developer can generate sample handbooks at `high`, repeat them at `xhigh` or `max`, and compare quality. Only where that comparison shows a measured gain is the higher level called for. In that case, `max_tokens` needs to leave room for the thinking as well as the reply.